**Q: A client sent `=?base64?SGVsbG8?=` with the padding stripped off. My decoder is lenient and can recover it, so can my MCP server just accept it?**

No. Under MCP SEP-2243 (created 2026-02-04), which mirrors JSON-RPC body fields into HTTP headers on the Streamable HTTP transport, invalid Base64 padding inside the `=?base64?...?=` wrapper is a mandatory rejection. Your server MUST respond with HTTP 400 and the `HeaderMismatch` error code. The SEP's text gives that code as `-32001`, but it was later reassigned, so use `-32020` when you implement against the current MCP specification. Compare the two forms:

```
=?base64?SGVsbG8=?=   valid
=?base64?SGVsbG8?=    invalid padding, reject
```

A network intermediary such as a proxy or gateway MAY reject the same request with a 400 status code, but it is not obliged to.